Two siblings share the code for their pottery studio's class-description writer. One exports a variable in her shell, the other signed in once with a command-line tool, and their server has a token set. They are about to write an `if` chain that picks the right login for each machine.

That chain is unnecessary with the Anthropic Python SDK. A Claude API client created with no arguments works with any of three credential sources:

- the `ANTHROPIC_API_KEY` environment variable
- the `ANTHROPIC_AUTH_TOKEN` environment variable
- a profile created by `ant auth login`

```python
import anthropic

client = anthropic.Anthropic()
```

The same line therefore serves all three setups. An explicit form also exists, `anthropic.Anthropic(api_key="your-api-key")`, but it is meant only for cases where one specific key must be injected.